**Walking away while Claude works**

You can ask Claude, "Research the top project management tools for small teams and write up a comparison. I'll check back later," and then shut your laptop. The research continues in the cloud, and the written comparison is in the conversation on your return. This is how more involved tasks behave in unified Claude, where chat and Cowork share one conversation (Pro, Max, and Ultra plans, plus Team and Enterprise plans with **Chat and Cowork unified** on). If the work depends on local files or apps, leave Claude Desktop open, because those tasks need it running.